**Q: I keep seeing MVB Bank mentioned as a Claude customer. What kind of bank is it, just a local retail bank?**

It is partly that. MVB Bank, founded in 1999, provides traditional retail and commercial banking services in its established markets. It also works with fintech companies nationwide, powering their solutions in four areas: payments, card issuance, sponsorship lending and online gaming programs. Anthropic's customer case study on MVB Bank lists it as a small company in the financial services industry, located in North America. The bank appears among Anthropic's customers because it uses Claude to build reusable "digital workers," which are automations that take on the bank's routine manual work.